**What does `token_lifetime_seconds` do in an Idira SWA federation rule? I assumed it controlled the SPIFFE token.**

It controls the other token. Two are involved when an Idira Secure Workload Access (SWA) workload calls the Claude API. SWA issues a JWT-SVID, a short-lived JWT carrying the workload's SPIFFE ID, and Workload Identity Federation exchanges it for an Anthropic access token. `token_lifetime_seconds`, a field on the federation rule, limits how long that Anthropic access token lasts:

```json
"oauth_scope": "workspace:developer",
"token_lifetime_seconds": 600
```

It isn't the only factor that can limit the access token's lifetime, but it is the one you set on the rule. The JWT-SVID's lifetime comes from the SWA trust domain's `jwt.token_ttl`, which should be `3600` seconds or less because Anthropic rejects longer-lived JWT-SVIDs by default.